**review-reputation and review removal requests**

The review-reputation skill in Anthropic's Small Business plugin addresses reviews that break a platform's rules. In that case Claude is told to explain the removal path to the business owner honestly, and the explanation has to include the point that most removal requests are declined. The skill directs Claude not to promise that the review will come down.